**Q: I assumed webhook routines in Claude Code launched with support for lots of event sources. True?**

No. At the April 14, 2026 research preview launch, webhook routines started with GitHub. A routine is a Claude Code automation configured once, and a webhook routine is one subscribed to kick off automatically in response to GitHub repository events. Claude creates a new session for every pull request (PR) that matches your filters and runs the routine. Anthropic's example prompt was: "Please flag PRs that touch the /auth-provider module. Any changes to this module need to be summarized and posted to #auth-changes." Anthropic said at launch that it planned to expand webhook-based routines to trigger from more event sources in the future.